**Q: The Agent Battle agent runs in Anthropic's cloud while the Minecraft bot runs on my laptop. So I assume I have to open a port or set up a tunnel for the cloud to reach me?**

You don't need either. In Agent Battle, Anthropic's workshop on Claude Managed Agents, the connection starts from your side: the Minecraft bot on your machine connects outbound to the event server. The cloud agent then reaches the bot through that same connection. As a result, according to the workshop's README, nothing on your machine is exposed to the internet and no tunnels are created. Connecting the bot to the event relay is one of the steps that the `/cwc-setup` command in Claude Code performs during setup.